**Delete chat in cURL, and the template it sets**

Delete chat uses the HTTP `DELETE` method against the chat's URL in the Claude Enterprise Compliance API:

```bash
curl --fail-with-body -sS -X DELETE \
  "https://api.anthropic.com/v1/compliance/apps/chats/{chat_id}" \
  -H "x-api-key: $ANTHROPIC_COMPLIANCE_ACCESS_KEY" \
  -H "anthropic-version: 2026-10-21"
```

The endpoints for deleting files, project documents, and projects reuse this pattern with a different URL. The Compliance Access Key must carry `delete:compliance_user_data`. The chat, its messages, and its attached files are deleted permanently, so run the command only with explicit authorization.